A test pipeline on Claude Platform on AWS might create a Claude Managed Agents environment, adjust it, and delete it when the run ends. It sends `POST /v1/environments`, then `POST /v1/environments/{id}`, then `DELETE /v1/environments/{id}`, so its role needs `CreateEnvironment`, `UpdateEnvironment` and `DeleteEnvironment`. Archiving through `POST /v1/environments/{id}/archive` would call for `ArchiveEnvironment`, and checking what exists with `GET /v1/environments` would call for `ListEnvironments`. To review the pipeline's activity in CloudTrail, look at Data events, the type used for these routes and for all environment work routes.